**Delivering the agent's proposed actions to the client**

During a conversation, the agent in the Claude Agent SDK email-agent demo can create concrete one-click operations, for example a payment reminder for one overdue invoice. These are called action instances, and they must reach the client to appear as buttons. The demo's Actions Specification (v2) has the server send them over WebSocket as an `ActionInstance[]` array under the key `actions`, along with the session's identifier. That server-to-client message is typed `action_instances`.

```typescript
// Generated by the agent during conversation
{ type: "action_instances", actions: ActionInstance[], sessionId: string }
```